A renovation contractor groups his to-do items by job site, with one group per house, and shares each group with the subcontractors involved. As jobs start and change, he has to create new groups, revise old ones and check who is on each. In Todoist these groups are projects, and the Todoist plugin for Claude in the Claude marketplace lists six project tools:

```
add-projects
find-projects
update-projects
project-management
project-move
find-project-collaborators
```

Judging by the names, `add-projects` suits a newly signed job, `find-projects` suits locating an existing one, and `update-projects` suits revising it. His question about who shares a project lines up with `find-project-collaborators`. The other two, `project-management` and `project-move`, complete the set of project tools that the Todoist listing names.